While a `/goal` is active in Claude Code, an evaluator model checks your completion condition after each turn, and the transcript shows every verdict that it returns. Press Ctrl+O to see the reason behind a verdict. The status view, opened by running `/goal` with no arguments, also shows the most recent reason, so you can see what Claude is working toward next.